The patterns for naming Model Context Protocol extensions and for negotiating their support between client and server were in use before they were written into a framework. When SEP-2133, the Extensions proposal created on 2025-01-21, set out identifiers such as `io.modelcontextprotocol/oauth-client-credentials` and its approach to capability negotiation, it stated that the design matched official extensions that already followed those patterns. The two it cited were ext-apps and ext-auth. That statement describes the design as accepted at Final status and does not cover later changes to MCP.